SDK auto-pagination for Claude Managed Agents (beta) comes as an iterator that follows `next_page`, the response cursor for the next page, on the caller's behalf. Every Anthropic SDK has one, but it is reached in two ways. Python and TypeScript let you iterate the list result itself. The remaining SDKs provide the iterator through a separate method, and looping over their plain list result yields a single page. In Python:

```python
for agent in client.beta.agents.list():
    print(agent)
```